**Tidying repeated arguments in a bike-share maintenance tool**

A developer's Python SDK code sends repair logs to an agent on a self-hosted Claude Managed Agents server. A reviewer suggests removing the beta argument from each request and setting it once where the client is created.

For the Files API, in preview on self-hosted servers, the SDK should receive `self-hosted-files-2026-12-09` with each call and not once on the client. A shared variable keeps the repetition small:

```python
client = Anthropic()
session_id = os.environ["SESSION_ID"]
betas = ["managed-agents-2026-04-01", "self-hosted-files-2026-12-09"]

for file in client.beta.files.list(scope_id=session_id, betas=betas):
    print(file.id, file.filename)
```

SDK session calls add the Managed Agents beta, `managed-agents-2026-04-01`, by themselves. The files beta remains the caller's job: a request that uploads, lists, reads, downloads or uses a file without it gets a `400` error. It is meant for the self-hosted server only, as the hosted service refuses it.